Staff at a cruise line use Claude Enterprise from shore offices, and a network engineer is building a tool to keep the permitted office ranges current. He can't work out who should issue its credential or where.

For a Claude Enterprise organization, the IP allowlist Admin API (beta) takes an Enterprise Admin API key. The primary owner creates it in claude.ai, inside the organization whose list the tool will manage, and the key reaches only that organization's list. It needs one of three scopes:

| Scope | Allows |
| --- | --- |
| `read:ip_allowlist` | Read the list |
| `write:ip_allowlist` | Read and replace the list |
| `read:org_audit` | Read the list and other organization data |

Because this tool changes ranges, the engineer asks the primary owner for a key with `write:ip_allowlist`. That single scope also covers the read that should come before every write.